Complete removal of Roots (`roots/list`), Sampling (`sampling/createMessage`) and Logging (`logging/setLevel`) from the Model Context Protocol (MCP) was allowed only in specification versions published more than a year after the version that deprecated them. Such versions had the option of dropping the features, while versions released inside that first year were obliged to keep them. The permission to remove appeared in the timeline of SEP-2577, created on 2026-04-14.